**Q: If our Owner restricts who can use Claude in Slack, can't the excluded people just DM Claude instead? I assumed that setting was a channel thing.**

It isn't limited to channels. The Claude Tag restriction on who can use Claude governs direct messages as well, so moving to a DM doesn't take someone outside its scope.

This holds for both versions of the setting. On Team plans, **Restrict to your organization** limits Claude to people with a Claude account in your organization, outside Slack Connect channels. On Enterprise plans, **Restrict to roles with Claude Tag access** limits Claude to members whose role grants the **Claude Tag in Slack** capability. Whichever one your Owner sets, it applies to DMs and channels alike.